An audit of an Instagram professional account's analytics, spanning reach, engagement, content performance and follower growth, is the job of one skill in a Claude marketplace plugin. The plugin is Instagram Insights – Automations.app, which analyzes Instagram Insights data through read-only skills, and the auditing skill is listed under the name `instagram-insights-audit`.